The `deployment_run.*` webhooks in Claude Managed Agents apply to scheduled runs only. `deployment_run.started` fires when a scheduled run begins, and `deployment_run.succeeded` or `deployment_run.failed` reports its result. A manual run emits none of the three. The result event carries the same `data.deployment_run_id` as the run's `.started` event, which lets a handler pair them. Here, in Python, `event` is the value returned by `client.beta.webhooks.unwrap()` and `runs` is an application dictionary:

```python
data = event.data
if data.type.startswith("deployment_run."):
    runs.setdefault(data.deployment_run_id, set()).add(data.type)
```